**How lessons from earlier tickets survived a context reset**

"Shipping info: Not found in knowledge base" was one finding that outlived a context reset in a Claude Cookbook support-ticket demo from November 24, 2025. Other items that carried over were knowledge base facts (refunds take 5-7 business days in the demo data), observed routing patterns (billing-team for billing and payment inquiries) and the work left (1 ticket). All of it sat beside the progress record in a summary generated during SDK-based automatic context compaction, the Anthropic Python SDK feature set by `compaction_control`. The tutorial advised server-side compaction when using Opus 4.6.